The owner of a fitness-coaching app used to top up prepaid credits for the first-party Claude API and treated the balance as a cap on costs. Having moved to Claude through AWS, she can't work out where to buy credits or how to bound her spending.

Claude Platform on AWS does not run on prepaid credits. Usage is charged through AWS Marketplace in billing units called Claude Consumption Units.

The cap she wants is a spend limit, and it lives in a different place from the billing: spend limits are set in the Claude Console. She reaches that console by signing in from the **Claude Platform on AWS** service page in the AWS Console. In short, AWS Marketplace bills the usage and the Claude Console holds the limit on it.